**How to list directories with brackets, braces, or parentheses in Claude Code's sandbox settings**

The `sandbox.filesystem` lists in Claude Code (such as `allowRead`, `denyRead`, `allowWrite`, and `denyWrite`) decide which paths sandboxed commands can reach. Follow these steps when a directory's name contains punctuation.

1. **Write a bracketed name as it is.** For a directory really named `[slug]` inside `app`, the entry is `./app/[slug]`.
2. **Leave off a trailing `/**`.** The plain entry already covers everything under the directory.
3. **Make sure the directory exists.** On macOS, Linux, and WSL2, `app/[slug]` has to be there when the sandboxed command starts.
4. **Look for one-character neighbors.** In every list on macOS, and in `denyRead` and `allowRead` on Linux and WSL2, the brackets are also a pattern. The entry then matches any path under `app` named with a single character from `slug`, such as `app/s` or `app/g`. If the entry is in `allowRead`, or in `allowWrite` on macOS, sandboxed commands can reach those paths as well, so rename any that should stay out of reach.
5. **Skip that check for names like `[user-id]` and `[post-id]`.** When the character left of the hyphen sorts after the one on its right, the name is exact. `./app/[user-id]` covers only that directory, in every list on every platform.
6. **Treat braces and parentheses as ordinary characters.** `~/data/{keys,tokens}` means one directory named `{keys,tokens}`. To cover two directories, add two entries:

```json
{
  "sandbox": {
    "filesystem": {
      "denyRead": ["~/data/keys", "~/data/tokens"]
    }
  }
}
```